**Internal support reply: "The Claude Code ZDR page lists disabled features. Does that list describe our setup?"**

Thanks for the question. It depends on how your team reaches Claude Code, because Claude Code is eligible for zero data retention (ZDR) under two separate offerings, and that page covers only one of them.

You wrote that your developers use pay-as-you-go API keys issued by a Commercial organization. In that setup, Claude Code is covered when the organization has a legacy zero data retention (Legacy ZDR) arrangement for the Claude API. If you aren't sure that it has one, check the contract terms or ask your Anthropic account representative.

The page you found, code.claude.com/docs/en/zero-data-retention, describes the other offering, called "ZDR for Claude Code on Claude Enterprise". It gives the full details of that offering, including which features are disabled and how to request enablement. It applies to Claude Enterprise organizations only and says nothing about how Legacy ZDR for the Claude API works, so its list of disabled features is not a description of your arrangement.

Should a team later use Claude Code through Claude Enterprise, that page becomes the right reference. Keep in mind that a Claude Enterprise organization isn't covered merely by being on Claude Enterprise. Coverage starts when Anthropic has enabled the offering for that particular organization, and a Legacy ZDR arrangement for the Claude API is a different thing.

One more setting is worth checking today. If metrics logging is enabled in Claude Code, productivity data, for example usage statistics, is exempted from ZDR and may be retained.